**How far back support reaches in the Opus and Sonnet lines**

Seven Opus models and four Sonnet models allow token spend to be tuned on the Claude API. The Sonnet group starts at Claude Sonnet 4.6 and continues through Sonnet 5, 5.5 and 5.6. The Opus group starts at Claude Opus 4.5 and takes in Opus 4.6, 4.7, 4.8, 5, 5.5 and 5.6. Whether the workload uses the Messages API or Managed Agents makes no difference there, as both support the same set. The control they share is effort.